Two add-ons are on the request ticket for a cosmetics brand's marketing channel in Slack: a tone-of-voice helper the brand built, and one that Anthropic published. The developer has names for both and IDs for neither.

Adding a plugin to a Claude Tag Bundle, which supplies Claude's tools in Slack, takes an ID beginning with `plugin_`, and the lookup differs by publisher. For the brand's own helper, she lists plugins with the Plugins API, filters by `owner_type=organization`, and copies the plugin's `id`. Her Enterprise Admin API key needs `read:plugins` for that.

The Plugins API doesn't list Anthropic's plugins. For that one, she reads the plugins of a Bundle that should run it, adds it to that Bundle in claude.ai, and reads again to spot the new ID. The Claude Tag API is a beta for Claude Enterprise organizations only.